After each browser action, whether it succeeded, failed or was refused, the Anthropic TypeScript SDK asks the driver what the browser now looks like. An error that escapes from that report ends the whole run, which is why a driver handles its own failures while building it. The function that produces the report is `browserState(ctx)`. In the beta browser toolset (`browser_toolset_20260801`) it is a mandatory option passed to the constructor of `BetaAbstractBrowserToolset20260801`, the abstract class that drivers subclass. It is not one of the methods that a subclass overrides.